One or two catastrophic failures leave a recognizable signature in maintenance data: the asset has lost many minutes to downtime but has failed only rarely. The likely responses concern a major component, a rebuild, or a spare that ought to be kept on the shelf. This reading of high minutes with low frequency comes from the Claude for Manufacturing plugin, whose breakdown-diagnosis skill sets it out in the asset-ranking batch mode known as bad actor mode.